**Worked example: handling one customer thread with Conversations & SMS for GoHighLevel**

This illustration follows a user who returns to a long customer thread and has MakeBox's Conversations & SMS for GoHighLevel plugin installed. Each step matches one of the plugin's skills, which are named tasks with a description of when they apply.

**Step 1: catching up.** The user asks to catch up on the message thread. That request fits summarize-conversation, which summarizes a whole GoHighLevel conversation with a customer across SMS, email, chat and calls. The summary covers three things: what the customer wants, what was promised, and what is open.

**Step 2: answering.** Suppose the summary shows an open question. The user asks for a reply, which is the job of reply-in-conversation. This skill writes inside that one conversation and draws on the whole thread. The reply can go by SMS, email, WhatsApp, Instagram, Facebook or live chat, and the user here picks WhatsApp. Sending happens after the user approves.

**Step 3: informing a colleague.** The summary also lists a promise that a colleague should know about. The user says "tell the team," one of the phrases in the description of comment-for-team. The skill adds an internal comment to the conversation that only the team sees. A mention of a colleague is optional, and the user asks for one.

**Step 4: cleaning up.** Finally the user says "mark as read" and asks for a star on the thread. The tidy-inbox skill marks GoHighLevel conversations as read or unread and stars or unstars them, for one conversation or many. It acts after approval and does so without hiding messages that still need an answer.